**PR-wide verification gates in Claude Code**

PR-wide gates apply a Claude Code verification chain, a set of skills that call one another, to every pull request (PR). Delba de Oliveira's July 22, 2026 article says this can happen once the chain is solid for your own changes. A teammate's change then passes the same gates, with the same skills, rubrics and standards, whether or not they remembered to invoke the chain. She advises holding off while the chain is still in flux, because every adjustment becomes a team-visible event.